"Show me something I can run before we pick a chat library," says the lead on a translation agency's glossary assistant. The developer has only code fragments and a terminal demo.

The `anthropics/claude-quickstarts` repository on GitHub holds three complete, runnable applications that put Claude Managed Agents (beta) behind a chat interface, one for each framework:

- `managed-agents/chat-sdk` uses Vercel's Chat SDK for a research analyst in a browser chat.
- `managed-agents/assistant-ui` uses assistant-ui primitives for a spreadsheet analyst.
- `managed-agents/copilot-kit-ag-ui` uses CopilotKit with AG-UI for a personal finance assistant.

In each app the framework draws the chat, while a managed session, which is a running agent instance, handles the agent loop server-side. Running all three lets the team compare the frameworks in working form, then keep the folder that matches its choice as a starting point.